**Naming a mod button for screen readers**

A screen reader needs a name to announce for each button that a Claude Code mod draws. (A mod is a plugin whose `ui.render` hook returns a tree of elements.) Both the VS Code extension and the Desktop app take that spoken name from the `Button` element's `label` prop, even though the Desktop app displays the children on screen. Choose wording that can serve as the button's name. With no value supplied, the text found inside the children becomes the default `label`.